**Decision guide: which launch tasks does your Linked billing app need?**

Linked billing, in the Claude Platform OAuth beta, lets customers link their organizations to your app so that it can bill them. Two questions shape your launch plan.

**1. How does your organization pay for its API usage?**

If Anthropic invoices you and you don't buy prepaid credits, you have invoiced billing. Once testing is over, that changes review, domain requirements, and the handling of later edits.

| Task | Invoiced billing | Otherwise |
| --- | --- | --- |
| Anthropic's review at publishing | Skipped, and the app is live on publishing | Required |
| Proving a domain to publish | Not needed | Needed, unless domains your organization has already proven cover the homepage and every non-local redirect URI |
| Changing a redirect URI on the live app | Saves with no domain check, confirmation, or review | Domains are checked, and the change goes to review |

An invoiced organization can also publish with no homepage, and the publishing rule for redirect URIs isn't applied to its app. Remove those items from the plan if you are invoiced. Keep client authentication on it, since that setup comes before publishing.

**2. Should a credential be limited to one customer?**

Linked billing supports using a separate credential for each customer, which restricts each credential to that single customer. The option is intended for single-tenant products, where each customer has its own deployment, and for sandboxes. Consider it if your product has either shape.